**Invoices that never get created**

A bookkeeping agent drafts invoices through the app's own functions. After long turns that paused and continued, some invoices go missing, because the code only looks at the final response for calls to run.

With Resumable Messages on the Claude API (beta, header `resumption-2026-10-08`), one turn can consist of several responses, and its client tool calls can be spread across them. When `stop_reason` is `tool_use`, the agent must run the calls from every response of the turn, apart from skipped calls. The last response might contain no `tool_use` block at all.

The agent then sends a new `user` message with one `tool_result` for each call that it ran. That request keeps `resumption` enabled and leaves the token out:

```json
"resumption": { "type": "enabled" }
```